**Git for Windows is installed, so I assumed the Ralph Loop plugin's hook would automatically run in Git Bash. That's how it works, isn't it?**

Not necessarily. The Ralph Loop plugin for Claude Code relies on a Stop hook, a bash script that blocks Claude's exit and sends the same prompt back. According to the plugin's README, the `bash` command on Windows may resolve to WSL bash instead of Git Bash. The README describes WSL bash as often misconfigured, and when it is picked up the hook can fail. Git for Windows is required for the script to run properly, but the command may still land on the wrong bash. The documented workaround is editing the cached plugin's `hooks/hooks.json` to use Git Bash explicitly.